**Q: A colleague told me that raising the MAD threshold makes single-cell filtering stricter, and that I should do that to hunt for rare cells. True?**

The direction is backwards. MAD (median absolute deviation) filtering sets outlier bounds as `median ± n_MADs × MAD`, so a higher number of MADs widens the bounds and keeps more cells. Raising it is still the right move for your project, because it is the permissive choice. The scverse QC guidelines in the single-cell-rna-qc skill of Anthropic's bio-research plugin suggest considering higher MADs when studying rare cell populations, when the dataset has high technical quality, or when cell types naturally have extreme values, such as neurons with a high mitochondrial percentage.